A developer at a bookkeeping startup has a report tool that requires `month` and `account`. She wants accountants to open the report app in Claude with one click, when nobody has supplied either value.

She is turning the tool into a global entry point, the mark that lets Claude list a remote connector's MCP App on the Artifacts page. An app opened this way starts without any request from the user. Every input on the marked tool should therefore be optional, and the app should show a useful starting state when the arguments are `{}`.

One more point affects her logic. Claude can choose a value for an optional input. If `month` arrives filled in, that doesn't prove the accountant picked it, so the app shouldn't treat the value as the user's choice.